**Why `/login` opens on the Cloud gateway screen**

An employee types `/login` in Claude Code and lands straight on a screen titled **Cloud gateway**, where the sign-in method is corporate single sign-on (SSO). The gateway URL is already in place, since an admin configured it beforehand. This is the login flow for organizations that run a self-hosted Claude apps gateway.